While the OAuth app that your live server uses is under a review that one of your changes started, hold off on resubmitting the connectors whose request that change canceled. The right moment comes after the app's review ends. What you make then is a second connector review request for sign-up from your connector, the Signing in with Claude beta feature that offers **Continue with Claude** when people add your connector.